The `trade-study-report` skill in Anthropic's Claude for Manufacturing plugin does not run engineering analysis; it reads scores that already exist and ranks design options from them. When analysis results are missing for every option, the skill tells Claude to run the comparison on judgment alone and to say so throughout. Every score must then read as judgment-based, and none is ever presented as analysis-based.